# Comparison: Four Tests Applied by the infringement-triage Skill

The ip-legal plugin in `anthropics/claude-for-legal` includes an `infringement-triage` skill that tells Claude to run each intellectual property right separately, because each has different factors. The table sets four of its tests side by side.

| Question | Authority | What is examined |
|---|---|---|
| False advertising | Lanham Act § 43(a), 15 U.S.C. § 1125(a) | Materiality, falsity or misleading nature, deception, commercial speech, injury |
| Copyright substantial similarity | The circuit's own test | Second Circuit: ordinary observer. Ninth Circuit: extrinsic / intrinsic under *Krofft* and *Swirsky*. Fourth, Seventh, Eleventh: variations |
| Fair use | 17 U.S.C. § 107 | Purpose and character of the use, nature of the work, amount and substantiality used, market effect |
| Design patent infringement | *Egyptian Goddess, Inc. v. Swisa, Inc.*, 543 F.3d 665 (Fed. Cir. 2008) (en banc) | Overall ornamental appearance, not individual elements |

The label "ordinary observer" appears under two rights. In copyright it names the Second Circuit's approach, and Claude is told to flag which circuit's test applies. For design patents, the observer is familiar with the prior art designs, and the question is whether that person would be deceived into thinking the accused design is the same as the patented design. The accused product must take the novelty distinguishing the patented design from prior art; "point of novelty" survives only as a guidepost within the test.

Fair-use factors are weighed as a whole. The first covers transformativeness and commercial versus non-commercial use, and the second contrasts factual or functional works with creative ones.

The false-advertising test is triggered by a competitor's comparative ad or a claim about product attributes. The statement is flagged as literally false, implicitly false or puffery, and puffery is not actionable. Substantiation evidence the claimant has or needs is also noted.